**Q: I never set the built-in web search to "ask", yet Claude Desktop still prompts before searches. Why might that be?**

Outside Auto mode, Claude Desktop on third-party (3P) asks before a built-in web search in two further cases:

- **Standing approvals are off.** `mcpPersistentAlwaysAllowEnabled` is `false`. The user can then allow searches for the remainder of the task.
- **The user opted in to prompts.** They set the tool to **Needs approval** on the **Permissions** tab of the server's page, found under **Plugins > Your plugins > Show all**.

Neither case triggers a prompt if the `websearch` entry in `managedMcpServers` sets `web_search` to `"allow"` in its `toolPolicy`:

```json
"toolPolicy": { "web_search": "allow" }
```